A snippet pasted from a forum into a cover-letter writer ends with `stream.GetFinalMessage()`. The Go developer only wants the whole letter in one piece after it has finished arriving, so it can be exported, but that line refuses to compile.

The snippet is wrong: a stream in the Claude API Go SDK has no `GetFinalMessage()` method. The complete reply is built by accumulation, meaning an empty `anthropic.Message{}` absorbs each event as the loop reads it. Here `ctx` is a context and `params` is an `anthropic.MessageNewParams`.

```go
stream := client.Messages.NewStreaming(ctx, params)
defer stream.Close()
message := anthropic.Message{}
for stream.Next() {
    if err := message.Accumulate(stream.Current()); err != nil { log.Fatal(err) }
}
if err := stream.Err(); err != nil { log.Fatal(err) }
```

When the loop is done and `stream.Err()` is nil, `message.Content` has the complete response, ready for the export step.